The binder-gauntlet skill in the anthropics/life-sciences repository sets limits on how confidence scores and developability results for designed protein binders may be read. Its limits language says that confidence filters, which screen designs by a structure predictor's confidence, "raise lab hit rates but do not predict affinity". It also says that developability descriptors, such as charge, hydrophobic surface and chemical liabilities, are shown against references and are not presented as pass/fail results.